**Matter-level posture in the `demand-draft` skill**

The `demand-draft` skill, part of the litigation-legal plugin in Anthropic's claude-for-legal repository, has a step called "Posture for this matter." It tells Claude to confirm four things with the user: the demand letter's tone, response window, marking and signer. This step comes before the pre-draft gate, the checklist that must be worked through before any drafting. Claude is to read the intake's `## Posture` section if one exists and to ask the user if it does not. Anything the intake failed to record gets captured here, and no practice-level default fills the gap.